**Q: Our backend stores the user's message first and only afterward runs a classifier that picks the effort. By then it's too late to affect this reply, right?**

It isn't too late. Per-message effort (beta on select Claude models, header `mid-conversation-output-config-2026-07-01`) lets the effort-only `system` message come directly after a `user` turn with new input, and Claude's reply to that very turn uses the new level.

```python
messages = [
    {"role": "user", "content": "Find the bug in this scheduling logic."},
    {"role": "system", "content": [], "output_config": {"effort": "high"}},
]
```

Keep in mind that the level isn't limited to one reply. It carries on through later turns until another message changes it, so append a new effort message when your classifier picks a different level.